The Sana from Workday connector for Claude, which brings Workday agents, data and actions into Claude, lists four tools on its marketplace page:

```
get_workday_plugin_run_status
send_a2ui_action_to_workday_plugin
send_action_to_workday_plugin
send_query_to_workday_plugin
```

One name begins with `get_` and the other three begin with `send_`. The listing gives the names alone, with no parameters or descriptions for them.